**From infrastructure to a READY runtime for the Canopy demo**

Getting the runtime to report `"status": "READY"` takes several steps, beginning with `make deploy-infra` for the infrastructure. Next, `make show-config` supplies the URI of the ECR registry where the Docker image goes. After a Docker login to ECR in us-east-1, the image is built for ARM64 and pushed:

```bash
docker build --platform linux/arm64 -t <ECR_URI>:latest .
docker push <ECR_URI>:latest
```

Then `make update-runtime-env` updates the runtime, `make get-runtime` is polled until READY appears, and `make reset` resets state. This sequence is how CLAUDE.md in Anthropic's archived riv2025-long-horizon-coding-agent-demo repository deploys the Canopy demo app.